**Is `x-api-key` alone enough for Enterprise analytics calls?**

*Writing a shell script with cURL against the Claude Enterprise Analytics API. I figured the key header is all that an admin-style endpoint needs.*

Two headers belong in the cURL request. The Analytics API key (an Enterprise Admin API key from claude.ai with the `read:analytics` scope) goes in `x-api-key`, and you also include the `anthropic-version` header, which states the API version. As for the address, the endpoints sit under this base:

```
https://api.anthropic.com/v1/organizations/analytics/
```

The Claude Enterprise Analytics API reference has the request examples, parameters, and response schemas for each endpoint under that prefix.